**Following one Claude Code Security webhook through the compliance feed**

To trace the history of an outbound webhook in Claude Code Security, match compliance activities on `webhook_id`, a required field that appears alongside the required `actor` on every webhook event. The optional `scan_project_id` can be missing or null on these events. The Claude Compliance API endpoint `GET /v1/compliance/activities` reports the lifecycle under four types: creation is `claude_code_security_webhook_created`, a change is `claude_code_security_webhook_updated`, removal is `claude_code_security_webhook_deleted`, and rotation of the signing secret is `claude_code_security_webhook_secret_updated`.